Disposable sandboxes and long-lived hosts recover differently after a self-hosted worker process in Claude Managed Agents (beta) is killed. If the sandbox served a single session and is thrown away, skip cleanup. If the host keeps running workers, a directory from the interrupted session is still on disk and must be removed ahead of the next session that attaches the same store; look for it under `/mnt/memory/`. Either way, the unsynced memory edits are lost, because a killed process never runs its teardown.